A freelance developer named Tomás runs Claude Code agents on his Mac and notices that build leftovers and browser data take up much of his storage. He is willing to delete anything that can be rebuilt later, and he wants to know which kinds of files a cleanup tool would go after.

According to its Claude marketplace listing, the MSApps Mac Agent Hygiene plugin clears regenerable caches, meaning data that can be produced again after deletion. Three kinds are named: Xcode DerivedData, leftover plugin clones, and browser-profile caches. Clearing these is one of the ways the plugin keeps a Mac running Claude Code agents from filling its disk.

To start, Tomás could say "free disk space" or "clean up the Mac". The plugin presents a plan first and applies it once he confirms.